**Five mistaken assumptions about the Create session dialog box and MCP tunnels**

Developers who attach a tunneled MCP server to a Claude Managed Agents session in the Claude Console may expect behavior that the dialog box does not have. MCP tunnels, which route traffic to MCP servers in a private network, are in research preview.

*"I can add the server to my existing agent here."* The dialog box adds MCP servers only to a new agent. At `platform.claude.com/sessions`, select the tunnel's workspace, click **Create session**, and choose **Create new agent** from **Agent**.

*"Every tunnel in my organization is offered."* The **Select a server** dropdown, on an **MCP server** card under **MCP servers**, puts tunnels first, but it omits any outside the selected workspace or lacking an active CA certificate.

*"The certificate only affects the list."* Anthropic verifies inner TLS to your proxy against the tunnel's registered CA certificates. A tunnel with none active cannot accept connections at all.

*"A blocking warning means I should check Allow MCP servers."* The recommended setup leaves that checkbox clear. When the Console warns that the environment blocks MCP servers, click **Edit environment**, add the host shown on the **Resolves to** line (such as `wiki.abcd1234.tunnel.anthropic.com`) to **Allowed hosts** under **Networking**, and save.

*"Once the form is filled in, I am finished."* Two tasks remain. Before clicking **Create session**, drop any vault under **Credential vaults** that this session has no use for, and if one stays, select the checkbox confirming your authorization to use it. After the session opens, ask the agent to use one of the server's tools. A tool call and then its result show that the connection works.